**Booking lessons and hearing when they begin**

Priya maintains the backend for an online tutoring company. Her app has to schedule a Zoom call the moment a parent books a lesson, and it also has to learn later when that call starts and who joins. One job needs an answer right away; the other arrives whenever Zoom reports something.

The partner-built Zoom plugin, found in Anthropic's knowledge-work-plugins GitHub repository, covers this combination. Among the references of its general skill is a guide titled "Automatic Skill Chaining: REST API + Webhooks". It gives executable patterns for workflows that need both halves: synchronous REST API operations, handled by the `zoom-rest-api` skill, and asynchronous event processing, handled by the `zoom-webhooks` skill. The guide includes a function that picks the skill chain, a reference architecture, and a minimal runnable Node.js example.